**Some projects in my usage export have no creator, and a few have no creation date either. What causes that?**

There are two causes in the response of the Claude API's Get Chat Project Usage endpoint (`GET /v1/organizations/analytics/apps/chat/projects`, Claude Enterprise plan, `read:analytics` scope). If a project was deleted before attribution was recorded, both `created_at` and `created_by` are null. Separately, `created_by` is null when the creator's account no longer exists.

When the values are present, `created_at` is an RFC 3339 timestamp such as `2019-12-27T18:11:19.117Z`. `created_by` is a user object with `type: "user"`, a tagged `id` (`user_...`) and an `email_address`. Code that reads these rows should allow null in both fields.